**Tracing two values through CMEK setup: the organization ID and the key ARN**

Setting up a customer-managed encryption key (CMEK) with AWS KMS moves one value in each direction. The Anthropic organization ID, a UUID without the `org_` prefix, goes into the AWS key policy. The key's ARN comes back into Claude.

The ID replaces `<ORGANIZATION_UUID>` in this policy statement:

```json
{
  "Sid": "AllowAnthropicCMEKCrypto",
  "Effect": "Allow",
  "Principal": {
    "AWS": "arn:aws:iam::915198916910:role/anthropic-cmek-client-us"
  },
  "Action": ["kms:Encrypt", "kms:Decrypt"],
  "Resource": "*",
  "Condition": {
    "StringEquals": {
      "kms:EncryptionContext:anthropic:org_uuid": ["<ORGANIZATION_UUID>"]
    }
  }
}
```

Removing the `kms:EncryptionContext:anthropic:org_uuid` condition makes verification fail.

The two values meet in the **Add key** dialog, on Claude Platform and on Claude Enterprise. You enter a **Display name**, choose **AWS KMS** and click **Continue**. The dialog then displays **Organization ID for the key policy**. Compare it with the policy, and go on only if the policy contains it. Paste the ARN into **KMS key ARN** and click **Add**.

On Claude Enterprise, adding the key is final. On Claude Platform the final step comes later, when the key is attached to a workspace. Either way, the key can't then be removed or replaced, and its deletion would leave Anthropic unable to recover the data under it.

A Claude Platform attachment ends with **Workspace settings updated.** in the Console. The trail then returns to AWS: after the key takes effect, your cloud provider's audit log shows Anthropic calling it.